**I've got "step 2 of 3 done" and then "all steps done" queued for the same async call. Which `status` wins?**

The newest one. With async tools on the Claude API, a message holds one result for each call, so join both late outputs into a single `tool_result` block. Put a line break between the texts and use the `status` of the most recent output:

```json
{
  "type": "tool_result",
  "tool_use_id": "toolu_01",
  "content": "Step 2 of 3 done.\nAll steps done.",
  "status": "completed"
}
```

Had the newest output been another progress note, the block would carry `"status": "running"`. The joining rule covers late outputs only, meaning those sent after the call's first result. Don't join a late output to that first running result.